**I've set up a few connectors for Claude before, and I like to see the tool names first. What does the Zoho PageSense one expose?**

The Zoho PageSense MCP connector, also called the Zoho PageSense MCP Server on the Claude marketplace, provides four tools, which are the named operations an AI assistant can call through it:

- `ZohoMCP_executeTool`
- `ZohoMCP_getFeatures`
- `ZohoMCP_getSchema`
- `ZohoMCP_listTools`

All four names begin with the `ZohoMCP_` prefix. None of them is named after a particular PageSense area, even though the connector can access insights from experiments, heatmaps, funnels, polls, and visitor analytics, and, with the required permissions, can manage experiments and personalization workflows.